Every key inside a `scores{}` object in a hillclimb eval's `state.json` refers back to a criterion definition. A score stored under `accuracy`, for example, belongs to the definition whose identifier is `"accuracy"`:

```json
{ "id": "accuracy", "label": "Accuracy", "kind": "binary", "scale": 1, "better": "higher" }
```

That definition cannot omit the identifier, which is required. Next to it sit a display name, a type, an upper bound for raw scores and a preferred direction. The hillclimb/v2 schema calls this object `Metric`, shaped `{ id, label?, kind, scale?, better? }`.